# Two small Python functions for a hand-written async tools loop

Async tools on the Claude Messages API let a slow custom tool call stay open while Claude Opus 4.8 or a newer model keeps working. The SDK's tool runner doesn't support them, so the loop is application code. These helpers are plain Python.

## Reading a call's state from a `tool_result`

```python
def call_state(block: dict) -> str:
    if "status" in block:
        return block["status"]  # "running", "completed" or "failed"
    if block.get("is_error") is True:
        return "failed"
    return "completed"
```

The function follows the API's equivalences. `is_error: true` says the same thing as `status: "failed"`, and a block with neither field says the same thing as `status: "completed"`. Both mean that the call is over. A `running` call still accepts results. The fields never need to be reconciled, since a block may not have both.

## Limiting one wait

The wait tool (`wait_20261101`, named `wait`) has an optional `max_wait_seconds`, the longest that a single wait can last. Valid values are integers from `1` to `86400`. The API relays the number to Claude and leaves enforcement to the application. Claude can also put an optional `timeout_seconds` in the input of a `wait` call, and the API doesn't act on that either.

```python
MAX_WAIT_SECONDS = 900
assert isinstance(MAX_WAIT_SECONDS, int) and 1 <= MAX_WAIT_SECONDS <= 86400

wait_tool = {"type": "wait_20261101", "name": "wait",
             "max_wait_seconds": MAX_WAIT_SECONDS}

def seconds_to_hold(wait_input: dict) -> int:
    asked = wait_input.get("timeout_seconds", MAX_WAIT_SECONDS)
    return min(asked, MAX_WAIT_SECONDS)
```

For the input `{"timeout_seconds": 120}` the function returns `120`, and for an empty input it returns `900`. The loop leaves the `wait` call unanswered for at most that long. No request is open in the meantime, so the timer has to be the application's own.